**How to extend claims screening with a new check (anthropics/healthcare)**

To give Anthropic's healthcare fraud-detection skill another deterministic check on claims, a developer drops one new file into its `scripts/` directory. That file exports an object with `id`, `tier`, `scheme`, `label`, `cat` and `needsJudgment`, optionally `link`, and a `run(claims, ctx)` function:

```
detector = {id, tier, scheme, label, cat, needsJudgment, link?, run(claims, ctx)}
```

The exported object is named `detector`, and the filename follows the pattern `dNN-<slug>.js`. The skill sits in the healthcare plugin of the anthropics/healthcare repository on GitHub.